`user.message`, `agent.custom_tool_use` and `session.status_idle` are three Claude Managed Agents (beta) event types to learn when replacing a Messages API loop.

- `user.message` is sent by you and gives the session a task.
- `agent.custom_tool_use` is received by your client, which responds by running the custom tool, one you declared with JSON Schema.
- `session.status_idle` is emitted by the session when the agent has nothing more to do.

Together they cover starting work, handling your own tools, and detecting the end.